**What happens, step by step, after I request a stop?**

*I'm writing a runbook for our self-hosted Claude Managed Agents fleet and want to describe what an on-call engineer should see after stopping a work item with default options.*

A default call to `POST /v1/environments/{environment_id}/work/{work_id}/stop` (beta) plays out in this order:

1. The work item's state moves to `stopping`.
2. The worker detects the change on its next lease heartbeat.
3. The worker cancels the session's in-flight tool calls.
4. The worker confirms the shutdown, and the work item becomes `stopped`.

Your engineer should therefore expect `stopping` first and `stopped` only after the worker confirms. Note one exception in the runbook: a Python SDK worker can't cancel a synchronous custom tool defined with `@beta_tool`, and it waits up to 150 seconds in total for such calls.